Priya teaches high-school biology and asks Claude to put small symbols beside each heading in her PowerPoint deck on cell division. The symbols fit surprisingly well, and she is curious where they came from and what was asked for.

In Claude for M365 with a Claude account sign-in, Claude can search Microsoft's icon library in PowerPoint. The search words that Claude writes travel through Anthropic's server at `pivot.claude.ai` to Microsoft's icon service. The request to Microsoft does not include the user's account or email address.

The add-in asks Claude for a single noun, such as "chart", but it does not limit what Claude writes. The words can therefore reflect the conversation or the presentation, so a term from Priya's slides may be what reaches Microsoft. Icon search is not available in third-party platform deployments.